A team whose Claude Managed Agents (beta) integration already creates agents and starts sessions can move on to more features without learning another beta header, with one exception. The header behind agents and sessions, `managed-agents-2026-04-01`, also enables Deployments, Credentials, Vaults, Multiagent and Outcomes. The exception is Memory Stores, the feature with a dedicated header: memory store endpoints take `agent-memory-2026-07-22` instead and return a 400 when both values arrive together.